**What to bring over when an MCP tunnel gains a Docker Compose host**

A new Docker Compose host for a Claude Enterprise MCP tunnel starts from copies of the first host's files. Four items travel: the Compose file `docker-compose.yaml`, the directory `config/`, the certificate `data/tls.crt`, and the key `data/tls.key`. The certificate and key need protection after they arrive, which means owner `65532` and mode `0600` on each. If moving them left a transfer copy anywhere, remove it.